Orphaned VNC connections pile up on a hotel laundry service's server whenever its overnight agent throws an exception. The agent, written in TypeScript, has Claude reconcile linen counts in a desktop program, and cleanup happens only on the last line of the script.

The agent's driver, the class that operates the desktop, is built on the computer toolset, which is in beta in the Python and TypeScript SDKs. It has a `close()` method that should run whether the job finishes or fails midway. A `finally` block around the tool runner's loop covers both outcomes:

```typescript
const client = new Anthropic();
try {
  const runner = client.beta.messages.toolRunner({
    model: "claude-opus-5-6",
    max_tokens: 1024,
    tools: [desktop],
    messages: [{ role: "user", content: "Reconcile tonight's linen counts." }]
  });
  for await (const message of runner) {
    console.log(message);
  }
} finally {
  await desktop.close();
}
```

Here `desktop` is an instance of the service's `BetaAbstractComputerToolset20260801` subclass. The tool runner is the SDK helper that runs the agentic loop.